**Q:** Choosing where to deploy Claude Managed Agents: the Claude API, Amazon Bedrock or Claude Platform on AWS. Same tools everywhere?

**A:** The release status is the same, but the tool list isn't. Claude Managed Agents tools are in beta on all three platforms, and the beta header is `managed-agents-2026-04-01`.

Amazon Bedrock is the exception on tool coverage: the web fetch tool (`web_fetch`) and the web search tool (`web_search`) are not available there. If a Bedrock agent needs to search the web, it can use AWS's Web Search Tool through Amazon Bedrock AgentCore Gateway. That alternative covers web search. Check whether your agent depends on either web tool before you settle on Bedrock.